**Q: Can I configure the Anthropic SDK for Claude in Microsoft Foundry through environment variables? We have Python and C# services using API keys.**

Yes. For API key authentication, the SDK's Foundry client needs two things: an API key, and either your Foundry resource name or a base URL. It picks these up automatically when the following variables are defined:

- `ANTHROPIC_FOUNDRY_API_KEY`: your API key.
- `ANTHROPIC_FOUNDRY_RESOURCE`: your resource name, such as `example-resource`.
- `ANTHROPIC_FOUNDRY_BASE_URL`: the full base URL, such as `https://example-resource.services.ai.azure.com/anthropic/`.

Your C# services are the exception. `ANTHROPIC_FOUNDRY_BASE_URL` works as an alternative to the resource name in every SDK except C#, so set `ANTHROPIC_FOUNDRY_RESOURCE` for those. The Python services can use either variable.